**Q: Seeing `anthropic:unknown:` followed by an ID in the tags of my Claude usage report. Is the response corrupt, and can I isolate those rows?**

The response is fine, and you can isolate them. In `GET /v1/organizations/analytics/usage`, the beta Get Token Usage By Dimension endpoint of the Claude API, `group.tags` lists each row's tag values under a namespace. Under the `claude_apps` namespace, a value that isn't one of the key's values is shown with a placeholder label in one of two forms:

- `anthropic:unknown:<id>`, where `<id>` is the value's ID
- `anthropic:unknown`, when the value has no ID

Both labels can be used as filters, so you can query just that usage. They are different from a null value, which means the usage has no value for that key. The `tags` field appears with content only when a tag is in `group_by[]`.